**Questions and answers: the "NPI Registry" listing in the Claude marketplace**

*Which tools does the connector provide?*

There are three. The listing names them as `npi_lookup`, `npi_search` and `npi_validate`, in that order, under the heading "Tools".

*What product do those tools belong to?*

They belong to the NPI Registry Connector. The Claude marketplace titles its entry "NPI Registry", while the description in the entry uses the fuller name.

*What does Claude gain from the connector?*

Claude gains access to the US National Provider Identifier Registry. The abbreviation NPI in the connector's name is short for National Provider Identifier.

*Whose information is in that registry?*

According to the marketplace listing, the registry covers HIPAA-covered healthcare providers in the United States, and it holds information about all of them. The listing's own words are "containing information about all HIPAA-covered healthcare providers in the United States."

*Does the listing's description extend to providers in other countries?*

It does not. The listing calls the registry a US registry and describes its contents only in terms of providers in the United States.

*Where is the listing found?*

Its address is claude.com/marketplace/plugins/npi-registry, and the page offers an "Add to Claude" link.